Creators, agencies, ecommerce businesses, SaaS companies and, as the listing puts it, "any industry" are the intended users of a Claude marketplace plugin for popups. The popup types it designs are lead capture, newsletter, discount, exit-intent and spin-the-wheel. The plugin's name is Popups Design & Copy - Automations.app.